**Q: The team name in our tokens is buried in an object: `"org": {"team": "search"}`. How do I make an Anthropic federation rule check it?**

Use the `condition` matcher. The `claims` matcher in a Workload Identity Federation rule handles only top-level claims with exact string values. Nested, numeric, boolean and complex claims, such as lists and maps, need a Common Expression Language (CEL) expression:

```text
claims.org.team == "search"
```

Write it narrowly. A CEL condition is a security boundary, and an expression that comes out `true` for more inputs than you intended grants broader access than you intended. Wherever a static matcher (`subject_prefix`, `audience` or `claims`) can state a constraint, prefer it. You can keep a subject check in `subject_prefix` and reserve `condition` for the nested value, since the JWT must pass every populated matcher.